While testing a built copy of the copilot-kit-ag-ui finance assistant from Anthropic's claude-quickstarts repository, a QA tester named Mei types a made-up address after the port number and gets a "not found" error. She wonders whether she has found a bug.

She has not. According to the demo's `verify` skill, which lists probes for checking the running server, a request to the root path returns the built `web/dist/index.html`:

```
GET :8799/
```

Port 8799 is the one the skill uses when it starts the server with stub IDs. The server has no SPA catch-all, meaning no fallback route that hands the single-page app's HTML to every unrecognized address. Unknown paths therefore return 404. Mei's useful check is that `/` comes back with the built page, and a 404 on an invented path is the expected behavior.